**Q: I've got a meeting tomorrow with an account I inherited last month. What's the quickest way to get Claude to brief me?**

Use `/call-prep`, a skill (a saved set of instructions for one task) in the Sales plugin for Claude. With the plugin added, type this in any chat:

```
/call-prep
```

It produces a pre-call brief for an upcoming meeting. The brief covers the attendees, the account history, context from prior calls drawn from transcripts, the status of open opportunities, and suggested discovery questions. For an inherited account, the history and prior call context show what was discussed before you took over.